Up to 200 published artifacts can be listed in one go by the Artifact tool since Claude Code 2.1.292, where the earlier maximum was 50. Approval rules shifted in that version as well. An artifact requesting connectors or other access continues to need approval, but a new artifact visible only to its user is published without asking when it comes from a scheduled or Run now routine run.